A yoga studio booking platform already has a parser for Claude API failures, and its developer is budgeting time to write a second one for the Compliance API on Claude Platform. She also plans to log only response bodies.

No second parser is needed, since Compliance API errors use the standard Claude API error format. The status code is non-2xx, and the JSON body contains an `error` object with `type` and `message`:

```json
{
  "error": {
    "type": "permission_error",
    "message": "Missing required scopes. Got: ['read:compliance_activities'] Needed one of: ['read:compliance_user_data', 'read:org_audit']"
  }
}
```

The logging plan does need a change. Error responses also carry a `request-id` response header, and its value should be included when escalating a failure to support. A body-only log would lose it, so she records the status, `error.type`, the message and `request-id` together.